**Confused about the split: my MCP server has an address and a secret. Do both go in the same Managed Agents object?**

No, Claude Managed Agents keeps them apart. The address belongs to the agent definition as an `mcp_servers` entry with `type: "url"`, a `name` and the `url`, and that entry carries no auth. The secret is stored in a vault, which holds credentials for the MCP server URLs that the agent declares. A session brings the two together by listing the vault in `vault_ids`. With the TypeScript SDK's beta methods, the two halves look like this:

```typescript
// Inside client.beta.agents.create({ ... })
mcp_servers: [
  { type: "url", name: "my-tools", url: "https://my-mcp-server.example.com/sse" },
],

// Inside client.beta.sessions.create({ ... })
vault_ids: [vault.id],
```